A cost tracker that reads only the top-level token totals of a Claude API response will miss everything the advisor model consumed. With the beta advisor tool, the advisor and the executor (the model that generates the response) are billed at different rates, so the top-level `usage` fields leave the advisor's tokens out and describe the executor alone. Accurate accounting needs both models' counts for each iteration, and the array that supplies them is `usage.iterations`.